At a travel agency, an engineer is wiring up a trip-planning assistant. He wants its instructions and abilities saved in one place, and he needs to watch each traveler's conversation progress, reply to it and feed back results from lookups.

Claude Managed Agents (in beta) models this with two objects. The Agent is a persisted configuration holding the model, system prompt, tools, MCP servers and skills. A Session is a run that references that Agent. Traffic on a session flows in both directions: the session streams events back to the developer, and the developer sends user messages and tool results in.

The engineer defines the trip planner once through `POST /v1/agents`. When a traveler opens a chat, his backend calls `POST /v1/sessions` with the stored agent ID, reads the streamed events, and sends in the traveler's messages and any tool results.